A team lead is about to drop a design because it shows a large oily patch, until a colleague asks which side of the protein the patch is on. The location matters in the developability checks reference of Binder Gauntlet, Anthropic's skill for designing and checking de novo miniprotein binders. Both hydrophobic-surface calculations, the hydrophobic-patch area and the per-residue SAP-like score of exposed hydrophobicity, are done twice. One pass covers interface residues, those within 4–5 Å of the target in the complex, and the other covers the non-interface surface. The interface is allowed to be hydrophobic, whereas a large hydrophobic patch on the free surface is the flag for aggregation and non-specificity. The interface hydrophobic fraction is reported as well, and the reference notes that BindCraft keeps binder surface hydrophobicity below 35%.